**Scope and OAuth formats for managed MCP servers in Claude Desktop**

A developer built an internal ticketing connector that the company pushes to everyone's Claude Desktop. Its entry lists the requested permissions as an array, and the connector has become unavailable.

Such connectors are entries in the managed configuration key `managedMcpServers`. Claude Desktop v1.40609.0 (2026-08-27) deprecated three older forms there. `scopes` is replaced by `scope`, one space-separated string. `oauth` is written as `true` or an oauth object, never a number or string. `oauth.scopes`, or `oauth.scope` as a list, is replaced by `oauth.scope` as one string.

After October 7, 2026, 12:00 PM Pacific Time, an entry with an old form is rejected, and that connector is unavailable until rewritten. The developer's corrected fragment reads:

```json
"oauth": { "scope": "tickets.read tickets.write" }
```